**Q: Is moving to 1.0.0 of the Anthropic Foundry SDK for TypeScript a drop-in upgrade? I figured the 1.0 label just meant it had stabilized.**

Don't treat it as drop-in. Version 1.0.0, released on 2026-10-21, added support for a new API version, `2026-10-21`, and Anthropic's changelog flagged that addition as a breaking change. The same item was listed both under breaking changes and under features, and it was the only change reported for the release. The API version string happens to match the release date, so `2026-10-21` names both. The preceding release was 0.6.0 (2026-10-14), so any upgrade from a 0.x version to 1.0.0 or later crosses this breaking change and deserves testing.